**`ListWalletsForCommit`** is the GraphQL query that the tres-data-collection-commit skill, in the TRES Finance plugin for Claude Code, uses when a user wants on-chain data collected for specific wallets only. It fetches the list of wallets from Tres Finance so the user can pick from real options. The query reads `internalAccount` and returns a total count along with four fields for each wallet.

```graphql
query ListWalletsForCommit {
  internalAccount {
    totalCount
    results {
      id
      name
      identifier
      parentPlatform
    }
  }
}
```